**Q: I'm new to Anthropic's finance repo. What is the merger-model skill actually for?**

The merger-model skill builds accretion/dilution analysis for M&A transactions. It belongs to the investment-banking plugin in Anthropic's GitHub repository anthropics/financial-services. Accretion/dilution analysis asks whether a deal raises (accretes) or lowers (dilutes) the acquirer's earnings per share, or EPS. The skill models three things: the pro forma EPS impact of the deal, synergy sensitivities, and purchase price allocation. Its description names three situations for using it: evaluating a potential acquisition, preparing merger consequences analysis for a pitch, and advising on deal terms.